How much proof of identity a privacy request needs depends on where it came from and what it asks for. A person who writes in from an authenticated session is already confirmed, and a matching email on file usually suffices for low-risk cases. Deletion requests and high-value accounts warrant more: an ID document, a phone check or a challenge question. These three approaches are listed in Step 2, identity verification, of `/privacy-legal:dsar-response`, the skill for Data Subject Access Requests in Anthropic's claude-for-legal repository. The method actually applied is the one set in the practice's CLAUDE.md configuration file.